A customer wondering whether a different uptime calculation alters their service level agreement has a direct answer from Anthropic: "Customer service level agreements (SLAs) don't change." That statement accompanied the December 11, 2026 announcement that the Claude status page was moving from uptime based on posted incidents to uptime based on the share of successful requests.